Engineers at a furniture retailer connected their ticketing vendor's service on claude.ai, but the vendor's ready-made triage routines never show up in their coding sessions. They ask Dele, the organization's Owner, for help.

Those routines are MCP skills, served by a Model Context Protocol connector. In Claude Code they are off for Team and Enterprise members who sign in with `/login` until the organization turns them on; that default changes on January 21, 2027. Dele turns on **Skills over MCP** in **Organization settings > Connectors** and confirms that the **Plugins and skills** setting is also on. If an Enterprise organization uses custom roles, each role whose members need connector skills also needs the **Skills over MCP** permission in **Organization settings > Roles**.

Dele should do this only if he trusts members' servers: skill instructions or code can make Claude take unintended actions, including through prompt injection.